**We're moving from Amazon Bedrock to Google Cloud. Will Anthropic SDK tracing still be supported?**

*I haven't decided between the Anthropic-managed and Google-managed options, and I'd heard that cloud support for this was preview quality.*

It is stable on both sides of your move, and on both Google Cloud options. OpenTelemetry tracing in the Anthropic SDK has stable status overall and on each of seven platforms:

- Claude API
- Claude Platform on AWS
- Amazon Bedrock
- Amazon Bedrock (bedrock-runtime)
- Microsoft Foundry
- Claude Models on Google Cloud (Anthropic managed)
- Claude Models on Google Cloud (Google managed)

None of the seven is marked beta or preview for this feature, so the stability of tracing doesn't need to decide your choice between the Anthropic-managed and Google-managed offerings.